Claygent, the AI research agent on Clay's sales outreach platform, can work with Claude to write an email based on what a prospect has published or said. Yash Tekriwal, Clay's Head of Education, explained in Anthropic's case study that Claygent scrapes the public web for the prospect's thought leadership, such as podcast appearances, blog posts and media mentions. A tailored prompt containing tone instructions and examples of good copy then produces a highly personalized email that references that thought leadership.